**Returning to a storage setup script and getting 401**

A team registers an Amazon S3 bucket through the Admin API, pauses while the AWS resources are created, and later runs the next request, which comes back with a 401 error. For customer-owned storage in Enterprise Frontier Safeguards (EFS, beta), the response to a 401 is to get a fresh credential. These requests use an access token with the `org:admin` scope, and such tokens last only a short time.